**Is "everything started" enough proof that a restore worked?**

*Server and sandboxes came up without errors after we restored self-hosted Claude Managed Agents from a backup. My colleague says that's sufficient to let traffic in. Agree?*

I wouldn't let clients in yet. The check for a restored deployment is an end-to-end one: start a session and ask the agent to run a command. The result decides what happens next.

- **The command runs:** start your clients again.
- **The command doesn't run:** keep the clients stopped and troubleshoot the deployment.

Your clients have been stopped since before you loaded the backup, so holding them back for this test only means leaving them off until that command has run.